**Error handling in `generate_message`**

`generate_message`, the method that calls the Claude API in Anthropic's Python customer support chatbot, wraps its request in try/except. On failure it returns the dictionary `{"error": str(e)}`. Its caller, `process_user_input`, checks for `"error"` after the initial call and again after the follow-up call that comes after a tool result, and returns an error message string in either case.

```python
try:
    response = self.anthropic.messages.create(
        model=MODEL,
        system=IDENTITY,
        max_tokens=max_tokens,
        messages=messages,
        tools=TOOLS,
    )
    return response
except Exception as e:
    return {"error": str(e)}
```